Counting rep activity by paging through individual action rows is something Claude is told never to do when it reports on a sales team's use of Common Room. The counting is left to the server, which returns the totals as one small table per call. This rule comes from the Common Room plugin's manager-report skill, and the tool that performs the server-side totalling is `commonroom_query_analytics`.